**Q: I'm new to Anthropic's `k12-lesson-differentiation` skill and I've heard it caps paragraph length. Is that right, or is it just a style suggestion?**

That's right, and it is a hard requirement for every document the skill produces. The skill's output contract explains that teachers consistently flag dense walls of text, so it prefers structure to prose. A paragraph may have at most 3 sentences. Anything longer gets split, turned into a list, or laid out with parallel items side by side. Bullets have their own limit: each one is a fragment carrying a single idea, about 15 words or fewer, and clauses are never chained together with semicolons. The skill is part of Anthropic's k12-teacher-skills repository.